**Q: What is "standing mode" in the crm-autopilot skill? I keep seeing it mentioned.**

Standing mode is the scheduled sweep of crm-autopilot, one of the skills in Anthropic's small-business plugin, published in the GitHub repository anthropics/knowledge-work-plugins. Without it, the skill only helps when the business owner remembers to use it. With it, Claude runs on a schedule and keeps the CRM (the owner's record of contacts and deals) current on its own. The skill's guide describes it as what turns the skill "from a tool the owner remembers to use into one that keeps the CRM current on its own." Consequential actions, such as sending a follow-up, are still only proposed and wait for the owner.